**Q: Do locally run Cowork sessions obey the org's content checkboxes or the device policy? And is it the same on a third-party deployment?**

The two cases differ. Cowork monitoring has two settings that choose which content OpenTelemetry events carry: the **Content capture** checkboxes in **Organization settings > Data and privacy**, and the `otlpContentCapture` key, a device policy deployed to each user's machine.

A Cowork session that runs on the user's computer follows both the checkboxes and the key. When both are set, its events carry only content that both include. A session on a third-party deployment follows the key only, so that's the setting to configure for those sessions.